**I need to filter on about 150 API keys pasted from an old spreadsheet. Any traps in the Usage and Cost Analytics API?**

Two apply directly. Each filter list takes up to 100 values, so 150 keys means two requests. The second trap is quieter: a mistyped ID in that spreadsheet won't raise an error. The beta Analytics API treats an unknown API key ID, an unknown workspace ID or a misspelled `models[]` name as matching nothing, and your total simply comes out short. The legacy Usage and Cost API returned an error for an unknown API key or workspace ID, so that safety net is gone. Check your IDs first with the List API Keys and List Workspaces endpoints or the Claude Console. While porting filters, rename the legacy `context_window[]` to `context_windows[]`.